**Triage guide: routing Claude credential requests**

A platform team fields many messages asking for "access to Claude." Three questions, taken in order, sort them.

**1. Is the job calling Claude or managing the organization?** Inviting members and reading usage are management tasks, and they use Admin API keys and tokens. Sending a message is a call to Claude, so continue.

**2. Does the request go through a cloud platform?** If so, that platform's credentials apply. This covers Claude Platform on AWS, Claude Models on Google Cloud, Claude in Microsoft Foundry, and Amazon Bedrock. Bedrock needs a follow-up question:

- `bedrock-mantle` is for the Messages API at `/anthropic/v1/messages`.
- `bedrock-runtime` is for the `InvokeModel` and `Converse` APIs and for SDK clients such as `AnthropicBedrock`.

**3. Where does the code run?** For accounts and organizations in the Claude Console (`platform.claude.com`), location picks the credential that identifies the caller on each request:

| Location | Method | Workspaces reached |
| --- | --- | --- |
| The developer's own computer | CLI sign-in | One |
| CI, or a server or cluster with an identity provider | Workload Identity Federation | One |
| An iOS or macOS app | App Attest | One |
| A server with no identity provider, or a tool that asks for a key | Developer API key | One or several |

Two sample requests show the guide at work. A vendor tool has a settings field that wants a key, so it gets a Developer API key. An engineer asks whether one CLI sign-in token can span two workspaces; it can't, because only a Developer API key reaches several.